Writing a small wrapper function for his studio's admin dashboard, a backend developer named Tomás has to decide what argument it should take. He wants to look up a colleague's record in their Anthropic organization and wonders whether to pass a name, an email address or something else.

For the Claude API's Get User endpoint, the answer is the user's ID. The route is `GET /v1/organizations/users/{user_id}`, and its only path parameter is `user_id`, a string holding the ID of the User to retrieve. A path parameter is a value written into the URL itself, in place of the braces.

Tomás therefore gives his function one string argument and builds the URL from it. For an ID such as `user_01WxYzAbCdEfGhJkMnPqRsTu`, the request goes to:

```
https://api.anthropic.com/v1/organizations/users/user_01WxYzAbCdEfGhJkMnPqRsTu
```

Nothing else in the path varies between calls.